**Self-test: sizing, counting and canceling with the Claude Message Batches API**

These exercises concern message batches, which are sets of Messages API requests processed asynchronously. The code is TypeScript, with `client` as an `Anthropic` client and `messageBatch` as a batch created earlier. Try each one before reading its solution.

**Exercise 1.** You have 180,000 short requests totaling 90 MB. What is the fewest number of batches?
*Solution:* Two. A batch takes up to 100,000 requests or 256 MB, and here the request count is the limit exceeded.

**Exercise 2.** You have 8,000 requests totaling 300 MB. Does one batch suffice?
*Solution:* No. The count is small, but 300 MB is over the 256 MB size limit.

**Exercise 3.** Print how many requests are in progress, how many worked and how many failed with an error.
*Solution:* Retrieve the batch and read `request_counts`:

```typescript
const batch = await client.messages.batches.retrieve(messageBatch.id);
const { processing, succeeded, errored } = batch.request_counts;
console.log(processing, succeeded, errored);
```

**Exercise 4.** What does this print?

```typescript
const cancelled = await client.messages.batches.cancel(messageBatch.id);
console.log(cancelled.processing_status);
```

*Solution:* It prints `canceling`, which is the `processing_status` on the batch that `cancel` returns.

**Exercise 5.** Two results come back, one with `result.result.type` equal to `"expired"` and one with `"canceled"`. Which one indicates that the request should be sent again?
*Solution:* The `"expired"` one calls for resubmission. The `"canceled"` one marks a request that was canceled. Keep this per-request value apart from `"canceling"`, which is a status of the whole batch.